The Finance plugin for Claude Cowork streamlines finance and accounting workflows. Its range runs from journal entries and reconciliation to financial statements and variance analysis, and it speeds up audit prep and month-end close. The plugin ships with the /journal-entry skill and seven other close-week skills, which are already structured to read source documents and produce a structured accounting record.